**Q: Curious about the history here: had any other standard already gone from a restricted JSON Schema to the full thing before MCP did?**

A: OpenAPI had, and Model Context Protocol (MCP) proposal SEP-2106 (created 2026-01-06, Final) cites it as precedent. OpenAPI 3.0 used an "extended subset" of JSON Schema with custom restrictions, such as requiring `nullable: true` instead of allowing `"null"` as a type. OpenAPI 3.1 accepted breaking changes to fully align with JSON Schema 2020-12, which brought better tooling compatibility and less ecosystem confusion.

SEP-2106 drew parallels with MCP's earlier tool rules: `inputSchema` allowed only specific fields, `oneOf` and `anyOf` couldn't be used, and `structuredContent` was object-only. Where OpenAPI's restrictions caused tooling confusion, MCP's caused SDK workarounds.